Account-wide access to the Zoom API through one token, shared by all requests, is one advantage claimed for caching a Server-to-Server OAuth token in Redis. Another claimed advantage concerns exit: when the app shuts down gracefully, it deletes the cached token with `await redis.del('access_token')`. Both points, headed "Single token for all requests" and "Graceful shutdown", come from the benefits list of the S2S OAuth with Redis example in the partner-built Zoom plugin, which is kept in the anthropics/knowledge-work-plugins repository.